**Q: I summed token usage across all our teams and got more than the whole company used. I figured someone in two teams would be split 50/50, so is this a bug?**

It isn't a bug, and usage is not split. Grouping `GET /v1/organizations/analytics/usage_report` by `rbac_group_id` (the RBAC group, or team) follows any-membership semantics: a user who belongs to several groups contributes their full usage to each of those groups' rows. The named-group rows overlap, so their sum can exceed the organization's total. To get the true org total, run the same query without `group_by[]`, which returns one combined row for each time bucket that has data. This legacy report is available on a Claude Enterprise plan with an API key that has the `read:analytics` scope.